**Which MCP servers stay on the device during a Claude Desktop SSH remote session**

Some MCP servers keep running on the user's own computer, or keep being reached from it, while Claude Desktop's Claude Code engine works on a remote SSH host. How the server was added decides this. Two routes keep a server on the device rather than the host: adding it as a managed MCP server, and including it in a plugin that sits in the `org-plugins` directory.